# Design note: retrying connector approvals

Our admin tool calls Approve Connector Request in the Claude Admin API to enable a directory connector and approve the members who asked for it. The endpoint belongs to the beta Connectors API, available to Claude Enterprise organizations only (not Claude Console organizations or those with HIPAA readiness enabled). This note sets the retry policy.

**After a `429`.** Approvals that enable a connector have a rate limit for each organization, on top of the Admin API's request limits. A `429` leaves everything as it was, so the tool can put the approval back in its queue with no cleanup.

**After a `503`.** The approval is not atomic, because it runs in steps that take effect separately. The call may have stopped midway, in which case a Connector it enabled remains enabled and members it approved remain approved. The tool must not report that nothing happened. It repeats the call, which completes the remaining steps.

**After a `503` with `block_not_removed`.** Only one step is left: removing the Connector Request Block, the setting that keeps members from asking for the connector. Repeating the call or deleting the block completes the work.

**Why repeating is safe.** Two rules cover the partial states. If the organization already has a Connector for the listing, the call creates nothing and approves the waiting members against that Connector, so no duplicate appears. The endpoint also accepts a request in `approved` status as well as `pending`, and when the request is `approved` and the Connector still exists, the call does no more than remove any block.